**Finding the flaws an attacker could really use**

A security engineer at a payments startup suspects that his current scanner misses problems. He wants detection that goes beyond a single method and that focuses on flaws someone could exploit.

Checkmarx Fusion SAST is the detection piece of the Checkmarx application security platform, and it uses two methods together. It runs deterministic scanning and adds Claude's reasoning. That pairing fits the description of Checkmarx Fusion as a hybrid code security engine.

According to Checkmarx's listing in the Claude Marketplace, the combination discovers the most comprehensive set of vulnerabilities that are exploitable. That is Checkmarx's own claim, and the engineer should report it that way to his team. Findings from detection can then move on to Checkmarx Triage Assist, which ranks each one by real-world risk in his environment.